Pressing `Esc` in Claude Code can be reported in two ways. While Claude is working, it counts as `stop`, like `Ctrl+C` or a stop request. At a permission prompt it counts as `permission_denied`, the value for any denial that ends the turn. Rewinding to an earlier message, or editing your prompt after Claude declines it, yields `rewind`, and anything else yields `other`. These four values belong to the `reason` field in the input of the `Interrupt` hook event, available in Claude Code v2.1.335 or later.